**What to ask a customer for, by cloud**

A customer on Google Cloud should send you both a project number and a project ID, whereas a customer on AWS sends an AWS account ID. Whichever cloud they use, ask also for a bucket name, which must be new, and for the region. With these in hand, your organization on Claude Platform has the bucket details required to register the customer's Google Cloud Storage or Amazon S3 bucket for Enterprise Frontier Safeguards (EFS).